CLAUDE.md, the instruction file that Claude Code loads every session, is a project's constitution and not a README, according to Twilio Director of Product Michael Carpenter. He advises anyone starting a first serious Claude Code project to write it as if onboarding a brilliant colleague who forgets everything between sessions. His reason: "Every instruction that isn’t in CLAUDE.md is an instruction that will be forgotten tomorrow."